A backend developer who usually maintains billing services is asked to look over a colleague's pull request in anthropics/anthropic-sdk-ruby, the GitHub repository of the Anthropic SDK for Ruby. She wants to know which findings deserve a flag and which are noise. The repository answers this in `REVIEW.md`, a file of code review instructions. It lists what a reviewer should report as "Important", in addition to functional bugs, and it separately lists what a reviewer should not report.

The first item on the list to report is a violation of the repository's `CLAUDE.md`. Saying that the change breaks the project's conventions is not enough: `REVIEW.md` says "Quote the rule". She finds the line in `CLAUDE.md` that the change breaks, copies it into her comment, and marks the finding Important.